Instructions, scripts, and resources often belong together, and the Claude API lets a developer supply them to Claude as one organized folder. When a Messages API request uses such a folder, the code execution tool delivers it, and it executes inside that tool's environment. Anthropic calls these capability-extending folders Agent Skills.